Small problems that no list of scenarios would have predicted, which Anthropic calls "paper cuts," were caught in one migration by four consecutive nights of autonomous testing. Claude had designed the end-to-end test suite itself. It ran the suite overnight, repaired what broke and ran it again. By Anthropic's July 16, 2026 account, this took place in the port from Python to TypeScript carried out by Mike Krieger, co-lead of Anthropic Labs.